A smart home app lets Claude control lights and thermostats through functions the developer defined in the Claude API. She has a response in hand and must work out which function Claude wants and which values to pass.

That information is in the `tool_use` block, the part of the response content that represents a call. It holds the call's `id`, the tool's `name`, and the arguments in `input`. With the Python SDK, where `response` came from `client.messages.create`, she picks the block out by its type:

```python
tool_use = next(block for block in response.content if block.type == "tool_use")
print(f"Claude called {tool_use.name} with {json.dumps(tool_use.input)}")
```

She chooses the function from `tool_use.name` and passes it `tool_use.input`. She keeps `tool_use.id` to send as `tool_use_id` when returning the result. This line finds only the first such block, which suits requests limited to one call per turn.